**Q: I'm an experienced dev and I skip theory-only courses. Does Claude Academy's MCP intro have you build anything real?**

It does. "Introduction to Model Context Protocol" on Claude Academy includes a hands-on project in which you implement a document management system using the Model Context Protocol (MCP). As part of it, you write MCP tools for reading and editing documents, using `Field` descriptions and type hints with the Python SDK. The course also examines practical integration patterns, including autocomplete functionality and context injection for AI conversations, and its client lessons show how everything connects in a complete application flow.